**Lab exercise: submit a one-request Claude message batch from C#**

*Goal.* Use the Message Batches API through the Anthropic C# SDK to send one request to `claude-opus-5-6` and wait until the batch has finished. A message batch is a list of requests that you hand over together and collect results for later.

*Part A: setup.* Import the three SDK namespaces, `Anthropic`, `Anthropic.Models.Messages` and the batch-specific `Anthropic.Models.Messages.Batches`. Add `System`, `System.Linq` and `System.Threading.Tasks`, then construct the client.

```csharp
using System;
using System.Linq;
using System.Threading.Tasks;
using Anthropic;
using Anthropic.Models.Messages;
using Anthropic.Models.Messages.Batches;

AnthropicClient client = new();
```

*Part B: submit.* Type in the call below and study the nesting before you run it.

```csharp
var batch = await client.Messages.Batches.Create(new BatchCreateParams
{
    Requests =
    [
        new()
        {
            CustomID = "req-1",
            Params = new()
            {
                Model = "claude-opus-5-6",
                MaxTokens = 1024,
                Messages = [new UserMessageParam { Content = "Hello" }],
            },
        },
    ],
});
```

Each entry of `Requests` has two parts. `CustomID` is your own label for the request, and `Params` holds what the request asks for: `Model`, `MaxTokens` and `Messages`.

*Part C: wait.* Hold off on reading results when `Create` returns. Pause for 60 seconds, fetch the batch again, and repeat until its status is `"ended"`.

```csharp
while (batch.ProcessingStatus != "ended")
{
    await Task.Delay(TimeSpan.FromSeconds(60));
    batch = await client.Messages.Batches.Retrieve(batch.ID);
}
```

*Extension.* Add a second request labeled `"req-2"` that asks for a haiku about rain. Where does its `MaxTokens` go? It goes in that second entry's own `Params`, since the setting is made per request. The loop in Part C stays exactly as it is.